**New to this. We have a Compliance Access Key with `read:compliance_org_data`. Do I have to request another key just to look at plugins?**

No, provided the Compliance API is turned on. `read:compliance_org_data` is the Compliance API's scope for organization metadata (names, types, roles, and groups) and for effective settings. While the Compliance API is on, that scope also grants every `GET` endpoint of the Claude Enterprise Plugins API, so your Compliance Access Key can read plugins with no second key.

Its reach stops at those reads. The scope does not let you write, so creating, updating or deleting plugins needs `write:plugins`. It does not grant marketplace validation either, which is the check of marketplace content before connecting it. Validation comes with `read:plugins` or `write:plugins`.